A logistics software vendor serves some customers through AWS and others through Google Cloud. Before promising a per-job spending ceiling for its route-planning agent, the lead engineer needs to know where the ceiling works and whether it limits model choice.

The feature is session budgets in Claude Managed Agents, a hard cap on one session's spend at public list rates. It is offered on the Claude API, on Claude Platform on AWS, and on Claude Models on Google Cloud (Anthropic managed), with beta status on all three. It is likewise in beta on every Managed Agents model, including `claude-opus-5-6` and `claude-sonnet-5-6`.

Requests need the beta header `managed-agents-2026-04-01`. One condition on models remains: creating a budgeted session returns a 400 error if it references a model with no public list price.